**How do I get my Claude Desktop off my organization's settings?**

*Hi! My Claude Desktop is signed in with my work account, and our admins manage it through the Enterprise Admin Console. I no longer need that setup on this machine. How do I leave it?*

Open the account menu in Claude Desktop and choose **Log out**. That is how an individual user leaves the organization's Enterprise Admin Console configuration, the Claude Desktop 3P settings that Anthropic hosts and that the app downloads after you sign in with your work account.

This covers one user. Administrators who want to move every device off the console handle that as a separate task, returning the fleet to MDM.